# Pairing session: a first Claude administration tool

*A junior engineer is sketching an internal tool for administering Claude, with a senior colleague beside her.*

**Junior:** I'd like to begin by calling one of the APIs to see what comes back.

**Senior:** Get the credential first. A program that manages a Claude organization needs one before it uses any admin API. Look at Admin API keys and tokens.

**Junior:** Does that depend on our organization type? We have Claude Console for building with the Claude API and Claude Enterprise for people using claude.ai.

**Senior:** Admin API keys and tokens serve both types, though the keys are named differently. Console Admin API keys manage the whole Console organization and are created only by admins. An Enterprise Admin API key works through the APIs its scopes cover.

**Junior:** With a credential in hand, which API do I call?

**Senior:** The job decides. Managing the organization is the Admin API. Reading activity records is the Compliance API. Tokens and cost come from the Usage and Cost Analytics API, and reports on Claude Code or Claude Enterprise use come from the Analytics APIs.

**Junior:** My first screen shows spend for both organizations. Is that two different APIs?

**Senior:** One. The Usage and Cost Analytics API reports token usage and cost for Claude Console organizations and Claude Enterprise organizations alike.

**Junior:** The second screen is for an engineering manager who asked about Claude Code.

**Senior:** That belongs to the Analytics APIs. They report either Claude Code use or how people use Claude in Claude Enterprise, and your manager wants the former.